Account binding on Claude Haiku 5.5 thinking blocks limits where those blocks can be reused. A thinking block is the content block in a Messages API response that carries the model's reasoning. Two kinds of account can send such a block back and have it work: the account that produced it, and an account linked to that one. If the block arrives from any other account, the API removes it before Claude Haiku 5.5 receives the input. The call still succeeds, but the model answers without the reasoning that the block carried.